The **Add** menu is where a new plugin (a package of skills, commands, and connectors) begins in the Claude apps. In claude.ai, it is on the your plugins page at `https://claude.ai/customize/plugins/yours`; go there and select **Add**. In the Claude desktop app, select **Customize** in the sidebar and then **Plugins**. Some sidebars show **Plugins** instead of **Customize**, and in that case you select **Plugins** directly. Either way, finish by selecting **Add**.